Renato, an IT administrator, is looking into an old complaint. A developer running a Claude Code version older than v2.1.283 in VS Code, with `DISABLE_TELEMETRY` set, reported that new conversations ignored the starting mode in `~/.claude/settings.json`.

That matches how the older versions worked. The key involved, `permissions.defaultMode`, sets the permission mode a session starts in, meaning which actions Claude can take without asking. Before Claude Code v2.1.283, the VS Code extension applied this key from managed settings or `~/.claude/settings.json` only on Pro, Max, Ultra, and Team plans, and only in sessions that fetch feature flags. `DISABLE_TELEMETRY` and third-party providers are examples of setups where sessions don't fetch them.

Renato's first check is therefore the version. From v2.1.283 onward that restriction is gone, although `claudeCode.initialPermissionMode` and a Manual, Accept edits, or Auto choice from the mode indicator still come ahead of `permissions.defaultMode`.